Porting a hand-written refusal retry from the Claude API to Microsoft Foundry leaves its fallback credit header valid, because the two platforms list identical options. Fallback credit is the Messages API beta that lowers the cost of retrying a refused request on another model. Whichever value the code sends among `fallback-credit-2026-07-01`, `fallback-credit-2026-06-01`, `server-side-fallback-2026-07-01` and `server-side-fallback-2026-06-01` is listed for Foundry too. The models need a separate check, since Foundry hosted on Azure supports fewer of them than the Claude API.